Seven IAM permissions govern environments on Claude Models on Google Cloud (Anthropic managed). Five are limited to the predefined roles `roles/claude.admin` and `roles/claude.user`: `environments.create`, `environments.update`, `environments.archive`, `environments.delete` and `environments.processWork`. The remaining two, `environments.get` and `environments.list`, are read-only, and `roles/claude.viewer` holds them in addition to the admin and user roles.